**Domain entry in Claude Tag**

A domain entry allowlists one hostname, with no credential attached, for every channel a bundle applies to. A bundle is a named set of connectors, repositories, domain entries, plugins, and instructions. When several bundles apply to a channel, the entries of all of them apply. To add one, an Owner or Claude Tag Admin opens the bundle's page from the **Bundles** tab under **Claude's access** in **Organization settings > Claude Tag**, clicks **Add** under **What's in it**, and chooses **Domain**. For one workspace or channel, the path is that place's page on the **Channels** tab, then **Add** under **Claude's access**, then **Domain**.